The team behind a board-game rules assistant keeps experimental dependencies behind a flag until they are declared stable. A developer added a step that measures each player's question before it goes to Claude, and a reviewer asked whether that step belongs behind the flag.

The step uses token counting, the Claude Platform feature that returns a message's input token total through `messages/count_tokens`. Its status is stable, not beta, so under the team's own rule it can ship without the flag. Its availability on the Claude API is stable too.

Token counting is also eligible for zero data retention (ZDR). That eligibility carries a condition: restrictions apply to Covered Models. A note in the repository that records the feature's standing should state all three points together, namely stable status, ZDR eligibility and the Covered Models restrictions.